# How to Draft and Save the Company Research Document in the Initiating-Coverage Skill

These steps follow the Task 1 (Company Research) template of the initiating-coverage skill, found in the equity-research plugin of Anthropic's financial-services repository on GitHub. They cover the frame of the document, the management and risk sections, and the file name.

**1. Set up the frame.** Put the title line `COMPANY RESEARCH REPORT: [Company Name]` at the top. Add the date, an analyst name if one applies, and the table of contents.

**2. Write the Management Team section.** Choose 3-4 key executives. Give each one a heading with name and title, then a biography of 300-400 words. After the last biography, add a section on governance.

```
[Name], [Title]
[300-400 word bio]

[Repeat for 3-4 key executives]

[Governance section]
```

**3. Write the Risk Assessment section.** Sort the risks under four headings and describe each risk. The template calls for 4-6 company-specific risks, 3-4 industry/market risks, 2-3 financial risks and 2-3 macroeconomic risks.

**4. Close with the sources.** Finish the document with a DATA SOURCES section that lists all sources along with their dates and URLs.

**5. Save the file.** The skill directs Claude to store the result as Markdown, named after the company and the date in the pattern `[Company]_Research_Document_[Date].md`. The skill illustrates the pattern with `Tesla_Research_Document_2024-10-27.md`.